**What characters am I allowed to use in OTEL_RESOURCE_ATTRIBUTES for Claude Code?**

Claude Code reads `OTEL_RESOURCE_ATTRIBUTES`, the environment variable that adds custom attributes to its OpenTelemetry export, as key=value pairs separated by commas. Only US-ASCII characters are allowed, and several ASCII characters are excluded too: control characters, whitespace, double quotes, commas, semicolons and backslashes. Commas only separate one pair from the next.

```bash
export OTEL_RESOURCE_ATTRIBUTES="department=engineering,team.id=platform,cost_center=eng-123"
```

The double quotes around the whole string are shell quoting and aren't part of any value. When a value needs a character outside the allowed range, percent-encode it.